**Q: Our IT team scripts everything else. How much of Claude Enterprise user administration can go into code, and is any of it still in beta?**

The Admin API has user management endpoints for Claude Enterprise (claude.ai) organizations. A script can do the following:

- List members and find one by email address
- Change a member's role
- Remove a member
- Sign a member out everywhere while keeping them in the organization
- Send invites and withdraw them
- Manage the enterprise's groups and who belongs to each
- Read the organization's custom roles

Of these operations, signing a member out everywhere is the one in beta. Custom roles are read-only through the API, so changes to them stay in claude.ai organization settings. Each request needs an Enterprise Admin API key whose scope matches that request.